**New to Claude Code. There's Opus, Sonnet, Haiku and something called Fable. Which model should I pick?**

Start with the default, Opus, which handles most coding well. From there, choose by the kind of job:

- Sonnet costs less on routine work.
- Haiku is a good fit for subagents doing simple jobs. A subagent is a helper that Claude delegates a piece of work to, such as collecting the files that import a module.
- Claude Fable 5.2 is one command away. To use it, run this in your session:

```
/model fable
```

How long Claude thinks is a separate control called effort, which you change with `/effort`.